A marketing manager rewrote his standing instructions for Claude, regrets it, and asks IT whether the activity log kept the earlier wording so he can paste it back.

The Compliance API feed, `GET /v1/compliance/activities`, can confirm that an edit happened but can't return the text. In a `claude_user_settings_updated` activity, three kinds of `updates` entry omit their values: `conversation_preferences` for the user's conversation preferences, `cowork_global_instructions` for the Cowork global instructions, and `claude_code_pr_steward_instructions` for the user's own instructions to PR Steward, the setting that lets Claude look after their pull requests. Each entry carries only a `type`:

```json
{ "type": "cowork_global_instructions" }
```

No `previous_value` or `current_value` field exists on these three. IT can point to the activity, including its optional `created_at`, but the manager has to recover the old wording from somewhere else.